A custom sandbox image on Kubernetes needs attention at every upgrade of self-hosted Claude Managed Agents. Start by comparing your Dockerfile against `kubernetes/sandbox/Dockerfile` from the new release archive. After that comparison, rebuild your image and push it. Skipping the rebuild leaves an outdated image in place, and sessions can then be missing features or not start at all.